# Questions and answers: setting up custom subagents in Claude Code

**Can I catch broken subagent files before starting a session?**
Yes. Point `claude plugin validate` at an `agents` directory to find files whose frontmatter fails to parse:

```bash
claude plugin validate ~/.claude/agents
```

It has two limits. Claude Code examines only the directory named, so a project's `.claude/agents` takes a separate command. It also stays silent about a file with valid frontmatter and no `name`, which Claude Code treats as documentation kept beside your agents and skips.

**My subagent spawns other subagents. Which model do they use?**
By default, a nested subagent you define runs on the model of the subagent that spawned it, unless its own `model` field names another. With the main conversation on Opus and a reviewer subagent on Haiku, Haiku is the default for everything in this list that the reviewer spawns: subagents with `model: inherit` or no `model` field, the built-in Explore, Plan, and general-purpose subagents, and forks.

**What happens if I set `CLAUDE_CODE_SUBAGENT_MODEL_FORCE` and forget `CLAUDE_CODE_SUBAGENT_MODEL`?**
Subagents run on the main conversation's model. The built-in Explore subagent is treated separately and runs on its built-in model, which is the parent conversation's model unless the parent runs Fable. In that case Explore uses the Opus model that the `opus` alias resolves to with a Claude subscription, an Anthropic Console account, or an LLM gateway reached through `ANTHROPIC_BASE_URL`. It stays on Fable on Amazon Bedrock, Google Cloud's Agent Platform, Microsoft Foundry, Claude Platform on AWS, or a Claude apps gateway.